Setting `serve: false` under `risk_detection` in the settings file turns off risk detection, the review of agent sessions for risks, on a self-hosted Claude Managed Agents server. After that change is applied, the console can't resume paused agents. Any paused agent that should run again therefore needs an administrator to click **Resume** on its page before the setting changes.